Models with preserved thinking invalidate thinking blocks that come after an edit to the tools, the system prompt or an earlier message. Modifying a tool definition is such an edit, and so is adding the web search tool. If a Claude API request then sends the invalidated blocks back, it can get a 400 error. Appending a message is the way to change tools or instructions without triggering that error.